**A review too big for one pass**

A paralegal at a property firm has several hundred lease agreements to go through, and she wants an agent to check each one for the same few clauses. She asks the firm's developer whether their agent can take on the whole pile as a single job.

The developer points her to an announcement that Anthropic made on October 9, 2026: Claude Managed Agents supports dynamic workflows, in beta, for large jobs. Dynamic workflows let an agent take on work that comes in many pieces, and Anthropic's own example is a review of hundreds of documents. Her leases have that shape, since each agreement is one piece of a larger task. The agent handles such work by writing a program that sends out many agents in phases and merges the results. The feature was released as a beta on the Claude Platform.